`maxTokens` and `model` resist two workarounds that the Anthropic Java SDK offers for other body parameters of a Claude API Messages request. The first is passing a `JsonValue` (a raw JSON value) to the builder method. The SDK reads both parameters before sending, so `create()` and `createStreaming()` throw an `AnthropicInvalidDataException`. The second is passing `JsonMissing.of()` to omit a required parameter, and leaving out either one makes both methods throw an exception as well. Set them with ordinary values:

```java
MessageCreateParams params = MessageCreateParams.builder()
    .maxTokens(1024L)
    .addUserMessage("Hello, Claude")
    .model(Model.CLAUDE_OPUS_5_6)
    .build();
```